**Q: I assumed `/effort` applies to everything in my Claude Code session, subagents included. Is that right?**

Only partly. The level you pick in the session, such as with `/effort`, or set with `--effort` is a fallback for subagents other than forks, forked skills, and teammates. It is used when the subagent has no `effort` field or per-invocation parameter, and when nothing comes from `CLAUDE_CODE_EFFORT_LEVEL`, the spawning subagent's `effort`, a level set only for the current turn, or `CLAUDE_CODE_SUBAGENT_EFFORT`.

Even then, the session level reaches only a subagent running on the main conversation's model. It doesn't apply to a subagent on another model. To choose the level for such a subagent, set the `effort` field in its definition.